Is it worth restricting who can hand-edit Claude's Slack settings? A developer at a real-estate listings site asks after her third incident in a month: instructions her Terraform configuration wrote for the agent-onboarding channel were overwritten by a well-meaning manager.

Claude Tag read-only mode is meant for two situations, and she has both. One is finding that people's changes undo what the pipeline set. The other is wanting changes to Claude's settings to go through the pipeline, meaning the scripts or Terraform configuration that call the Claude Tag API. The mode makes claude.ai and Slack refuse most manual Claude Tag changes, though exceptions remain, such as editing what a Claude Tag Bundle holds.

She asks an organization owner to turn on **API / Terraform read-only mode** on the **Advanced** tab of Claude Tag's **Slack** page. The beta Claude Tag API serves Claude Enterprise organizations only.